**The `managed-agents-2026-04-01` beta header**

`managed-agents-2026-04-01` is the beta header for Claude Managed Agents. The feature has beta status, and that status is the same on each of its four supported platforms:

| Platform | Status |
| --- | --- |
| Claude API | beta |
| Amazon Bedrock | beta |
| Claude Platform on AWS | beta |
| Claude Models on Google Cloud (Anthropic managed) | beta |

Amazon Bedrock and Claude Platform on AWS are separate entries in the list, and Managed Agents is offered on both.